**Q: Reopening my huge old Claude Code sessions used to take ages. Has anything been done about that?**

Two consecutive releases addressed it. Claude Code 2.1.116 made `/resume`, the command for returning to an earlier session, significantly faster on large sessions. Anthropic's changelog gives the gain as up to 67% on sessions of 40MB and more, and says that sessions with many dead-fork entries are handled more efficiently.

Version 2.1.117 then gave the `/resume` command a new prompt: for stale, large sessions it offers to summarize them before re-reading them. The `--resume` command-line flag already behaved that way, so the change brought the slash command into line with the flag.